# Easily confused pairs in Claude Code Remote Control

Remote Control is a Claude Code feature for picking up a session that runs on your machine from somewhere else: a browser at claude.ai/code, or the Claude app on an iOS or Android phone or tablet. Three distinctions are worth keeping straight.

**Is a Remote Control session the same as a cloud session?**

No. Seeing a session in a browser does not mean it runs in the cloud. Cloud sessions execute on cloud infrastructure. A Remote Control session executes on your own computer and interacts with the filesystem there.

**Do `claude remote-control` and `claude --remote-control` behave alike when I am not signed in?**

They do not. Remote Control requires a claude.ai sign-in, which you complete by running `claude` and using `/login`. Without an eligible login, the two forms diverge:

```bash
claude remote-control     # exits with an error
claude --remote-control   # opens an interactive session, Remote Control off
```

The second case is easier to miss, because a session does open. If you started with the flag and Remote Control is off, check your login.

**Are photos and other attachments handled the same way?**

Both can be attached in the Claude app or at claude.ai/code, and a caption is optional for either. After that, they differ. A photo reaches Claude directly within your message. Any other file is first downloaded to your machine by Claude Code, which then passes it to Claude as an `@` file reference.